**Q: So here's a fun one. I'm using the Claude Code Migration Kit, settings.json needs a change, and Claude says the platform won't let it edit that file. What's supposed to happen now?**

The next move is yours. According to the CLAUDE.md of Anthropic's Claude Code Migration Kit, when the platform's own safeguards (self-modification protection) block Claude from editing settings.json, the file that denies expensive commands inside loops, that is not an error to work around. The human either makes the edit manually or serves as build daemon per prompts/05. Routing around a live deny is forbidden no matter which layer enforces it. The file adds that "Run 3's agent was blocked at exactly this point and correctly escalated."